An operations developer watches an agent crawl through a daily low-stock check and wants to learn where the time goes. Cycle 2 of the StockPilot workshop, from Anthropic's Code with Claude 2026, is built on that problem. She first runs task F1, the daily low-stock sweep, which is slow and takes 5+ minutes. To diagnose it she asks Claude Code, "Count tool calls in the F1 transcript by name". The workshop's suggested decision is to drop the data-dump tools in `agents/starter/agent.py`, so that the agent uses Bash over the CSV files in its Claude Managed Agents sandbox. This matches the workshop's rule that a tool returning more than 2k tokens should give way to code execution. She redeploys and verifies on the same task:

```bash
uv run deploy starter
uv run evals --agent starter --task F1
```